# Bring Your Own Storage in the Zoom Video SDK

BYOS, short for Bring Your Own Storage, is a feature of the Zoom Video SDK that saves cloud recordings straight into the customer's own Amazon S3 bucket. Nothing has to be downloaded. Zoom uploads files such as .mp4, .m4a and .txt, and it authenticates to AWS with either an IAM role or an access key. The feature is covered in a use-case guide of the Zoom plugin for Claude, which sits in the partner-built folder of the anthropics/knowledge-work-plugins GitHub repository.

According to that guide, BYOS is available for Video SDK only. Zoom writes to S3 while the recording is in progress, the customer supplies just a bucket and credentials, and there is no bandwidth cost. Zoom Meetings relies on a different approach, the Recording Download Pipeline, which starts once the recording has completed. In that model the customer downloads from Zoom and uploads to S3, runs a webhook server with download code, and pays for the download.

Inside the bucket, BYOS recordings follow a fixed, date-based path:

```
Buckets/{bucketName}/cmr/byos/{YYYY}/{MM}/{DD}/{GUID}/cmr_byos/
```

A BYOS cloud recording is split across two places. Its metadata stays at Zoom, where the Zoom APIs or the web portal manage it. Its recording files live in the customer's S3 bucket, where the customer or AWS manages them. To manage, play and download BYOS recordings, developers use the Video SDK Cloud Recording APIs.